`/clip` and `/shorts` are commands in the VideoDB plugin for Claude. `/clip` cuts a clip or highlight reel from a video, given either a time range or a description of highlights:

```
/videodb:clip <YouTube link, URL or m- id> <mm:ss-mm:ss | "highlights of ...">
```

`/shorts` picks the best moments of a long video for vertical Shorts, Reels or TikToks:

```
/videodb:shorts <YouTube link, URL or m- id> [how many, how long, what kind of moments]
```

Each command identifies the video by a YouTube link, a URL or an m- id.